**Q: A PNG I got from Claude has "Content Credential" metadata. What is that?**

A Content Credential is signed provenance metadata, which is information about where a piece of content came from. Claude attaches one when it generates a supported file type, for example a PNG or a JPEG. The format follows the open standard of the Coalition for Content Provenance and Authenticity (C2PA), which is used across the industry to record content provenance.

When that signed metadata label is present, it signals that the file was processed by Claude. It doesn't confirm the file's full provenance on its own. The metadata can also be stripped through format conversion, re-saving, screenshots, or other means, so later copies of your PNG may not have it.